**Is testing the Keycloak realm for our self-hosted Claude Managed Agents grants a one-time job at launch, or do we have to come back to it?**

You come back to it on three occasions.

* **A test fails:** Fix that check and then repeat every test, not just the one that failed.
* **Any upgrade:** Repeat the tests while no agent works, because every test change except the role removal can stop any agent.
* **A change to roles:** Repeat the role removal test. For each role, remove only that role from the test agent's user, call a tool that needs it, and confirm that the session's deployment log has `did not accept`.

Delete the test agent's Keycloak user after each round, since it holds the role of every scope.